**Q: Set `max_tokens` too low on a Claude batch that's already running. How do I raise it?**

You can't change it in place. The Message Batches API doesn't allow a batch to be modified after submission. Cancel the running batch, then submit a new one with the corrected value. With the Anthropic Python SDK:

```python
import anthropic

client = anthropic.Anthropic()

message_batch = client.messages.batches.cancel(
    "msgbatch_01HkcTjaV5uDC8jWR4ZsDV8d",
)
print(message_batch)
```

Cancellation might not take effect immediately. Right after the call, the batch's `processing_status` is `canceling`, and you can poll until it becomes `ended`. The canceled batch might hold partial results for requests that were processed before the cancellation.